Brand and product assets for a design system can be uploaded at two points in standalone Claude Design (claude.ai/design): during onboarding, or later from organization settings. Reaching the onboarding flow takes an organization, either an existing one that you select or a new one that you create. Both choices begin with the current organization name, which you click in the lower left corner of the project picker. After choosing, complete the onboarding flow that opens.